"Which field do I change to get a readable account of the reasoning?" asks a developer whose home-brewing calculator uses Claude to adjust hop quantities. She already streams replies through the Claude API's Python SDK and wants brewers to read how Claude weighed the numbers.

The setting lives inside the `thinking` field of the Messages request. Thinking is Claude's reasoning before its answer, and setting `display` to `"summarized"` asks for a summary of it in the stream:

```python
client = anthropic.Anthropic()

with client.messages.stream(
    model="claude-opus-5-6",
    max_tokens=16000,
    thinking={"type": "adaptive", "display": "summarized"},
    messages=[{"role": "user", "content": "Scale 28 g of hops from 19 L to 50 L."}],
) as stream:
    for event in stream:
        print(event.type)
```

`display` sits next to `type` in the same object. On Claude Opus 5.6, the summary shows up after the reasoning ends, so it follows a pause. Claude may also skip thinking and begin with text.